**I'm new to this. What can I import into Claude Desktop on 3P, and why does it ask whether the file is mine?**

Once your administrator turns on `enabled` under `claudeAiImport`, Claude Desktop on third-party (3P) accepts three sources: an export file from another device, a claude.ai data export, and earlier sessions on the same device.

The question appears because the app has no way to verify who made an export file, so it relies on you to confirm that the file is your own. If you don't confirm, the import is restricted to the sessions, together with the projects and attached files that those sessions use. Import only exports that you made yourself.